**I'm stuck between two failure modes. In one run my 10x and Smart-seq2 cells stay apart, and in another the correction goes too far. What do I tweak for each?**

The troubleshooting table in the sysVI batch-correction reference of the scvi-tools skill (bio-research plugin, anthropics/knowledge-work-plugins) covers both. When systems, such as your two technologies, don't mix, it says the system effects are too strong, and the fix is to use more genes and increase `n_latent`, the number of latent dimensions. For over-correction, it names a model that is too aggressive as the cause, and the fix is to reduce `n_layers` or use scANVI. Both `n_latent` and `n_layers` are arguments to `scvi.model.SCVI`.